**Why one customer scores models on 24+ legal measures**

Because a confident-sounding hallucination does more harm in litigation than giving no answer, one company runs every model through 24+ scorers built for legal work. Refusal correctness, memory leakage, ungrounded case quotes and citation accuracy are among them. Without naming a model version, the company said Claude wins its internal comparisons every time on the metrics that matter for legal work, above all grounding and citation faithfulness, and that the highest-stakes parts of its pipeline therefore run on Anthropic. Its statement is on Anthropic's Claude for legal teams page.